After asking the Claude API to count tokens, code still has to pull the number out of the response object. In the Anthropic Python SDK, `client.messages.count_tokens` returns an object, and the count is the integer in its `input_tokens` attribute. The attribute can be read straight off the call, as this helper for `claude-opus-5-6` does:

```python
from anthropic import Anthropic

client = Anthropic()
def count(text: str) -> int:
    return client.messages.count_tokens(
        model="claude-opus-5-6",
        messages=[{"role": "user", "content": text}],
    ).input_tokens
```